Sofia's gardening app has a forecast function that needs a city and can optionally take a temperature unit. So far she has described those arguments in a paragraph of prompt text. She wants a structured description for Claude on Microsoft Foundry, and later on Google Cloud (Google managed).

The `tools` array of the Claude Messages API is the place, and Anthropic's examples for both platforms use one shape. A tool has a `name` and an `input_schema`. The schema has `"type": "object"`, `properties` that each carry a `type` and a `description`, and a `required` list.

```json
"tools": [
  {
    "name": "get_forecast",
    "input_schema": {
      "type": "object",
      "properties": {
        "location": {"description": "The city and state, e.g. San Francisco, CA", "type": "string"},
        "unit": {"description": "Unit for the output - one of (celsius, fahrenheit)", "type": "string"}
      },
      "required": ["location"]
    }
  }
]
```

Only `location` appears in `required`; Sofia leaves `unit` out of that list.